A junior developer joins a team making a mobile app where musicians rehearse together over live video. He has to sketch the life of a call from start to finish and is unsure what happens in which order.

According to the "React Native Video Sessions" use case in the partner-built Zoom plugin for Claude, a React Native app on the Zoom Video SDK typically follows five steps:

1. The backend signs a short-lived Video SDK JWT (JSON Web Token).
2. The app initializes the SDK provider and listeners.
3. The app joins the session with a tokenized config.
4. The app drives helper APIs and event-based UI state.
5. The app leaves the session and cleans up resources.

Only the first step belongs to the server, and the remaining four run in the app. For his rehearsal app, helper features such as chat or recording fall under step four.